Two planted defects produced two findings when the Claude Cookbook's scheduled repository reviewer (Claude Agent SDK, Python) recorded its first review: F1 for a missing zero guard in `app/math_utils.py` and F2 for environment values printed by `app/config.py`. A one-to-one count is not guaranteed, because a single defect may be reported as several findings. The agent took 10 turns, met 3 denials, reached for `Glob`, `Read` and `StructuredOutput`, and still finished with `subtype=success` and the verdict `concerns`. The summary line for this unresumed cold run is labeled `RUN-1`.